Two engineers on a logistics team disagree about which kinds of messages a client and a server may exchange. One has been reading the Python library's code to build a list, the other has been reading the TypeScript library's code, and each treats their own notes as final. They need one place that settles the question.

For the Model Context Protocol (MCP), that place is the official MCP specification repository on GitHub. It defines the complete list of MCP message types and is the authoritative source for how MCP should work. The specification is kept separate from the various SDK repositories, such as those of the Python and TypeScript SDKs. Instead of inferring the protocol from either SDK's code, the two engineers should check their lists against the specification repository and follow what it defines.